A growth analyst worries that a chat assistant will happily project a full year from three weeks of jumpy numbers, or draw a retention chart that ignores customers who already left.

Anthropic's internal Slack analytics agent, built on Claude Tag, has two skills (markdown instruction files) aimed at these cases. Its forecasting skill covers when and how to fit a simple trend, what seasonality assumptions to make, and when to refuse because a series is too short or too noisy. Its cohort and retention analysis skill holds the standard cohort definitions, the retention curve template that is reported to leadership, and the gotchas that trip up naive implementations, including left-censoring and survivorship. Anthropic's data team described both in August 2026 as part of a set of analytics or runbook skills mounted alongside its knowledge skill.